Time saved, how often a task comes up and how straightforward automating it would be are the factors for choosing a first AI automation in a small business. The pick is a single task, drawn from work already sorted as "AI can handle" or "AI can assist", and the learner justifies it in one short sentence. Claude Academy's AI Fluency for Small Businesses course calls this last part of its "Mapping automation opportunities" exercise "Prioritize".